A paralegal is about to sign in to Claude Desktop on her new workstation. Her agency's Claude for Government organization doesn't allow export and import between computers, the feature that moves data in a zip file, yet she wants her chat history to follow her.

Her IT administrator can copy the Claude Desktop data for her, and timing matters. Ask for the copy before you use Claude on the new computer, because the copy replaces any Claude Desktop data already there. If the paralegal spent a week chatting on the new workstation first, the copied data would take the place of that week's data.

To check whether your organization allows the move, open **Settings > Import & export** in Claude Desktop and look for an **Export…** button.